When understanding code means reading dozens of files, Anthropic advises having a separate Claude instance explore the codebase and send back a summary, so that synthesized findings reach the main conversation rather than raw file content. When sub-tasks don't depend on each other, as with updating patterns in multiple components, running several instances at once generally takes less time. Both recommendations concern Claude Code subagents, which each work in their own context window.